Whether handing data to a vendor counts as a regulated "sale," "share," or another disclosure category is a question to research under every applicable legal regime. It comes up when a company's privacy policy promises not to sell or share data with third parties while a planned activity gives data to a vendor that will use it for its own purposes. Claude is directed to carry out that research by `/privacy-legal:use-case-triage`, the triage skill of the privacy-legal plugin in Anthropic's claude-for-legal repository.